An MCP tool definition can give a human-readable title and can suggest whether the tool leaves its environment unmodified, whether its updates may be destructive, whether repeated identical calls add no effect, and whether it reaches external entities. Under Model Context Protocol specification 2026-07-28, these map to the string `title` and the booleans `readOnlyHint`, `destructiveHint`, `idempotentHint` and `openWorldHint`. Together they are the five optional properties of `ToolAnnotations`, each an unguaranteed hint.

```json
"annotations": {
  "title": "Resource Finder",
  "readOnlyHint": false,
  "destructiveHint": false,
  "idempotentHint": true,
  "openWorldHint": false
}
```